**Q: If I give the litigation-legal plugin our hold notice template during setup, later holds will be based on it. Is that right?**

Yes. The `/cold-start-interview` skill, part of the litigation-legal plugin in Anthropic's claude-for-legal GitHub repository, captures three things about an in-house team's legal holds: the template, the issuance protocol and the refresh cadence. Your hold template is requested as a seed document, an existing exemplar that Claude can read during the interview. These answers come from the House style pillar of the in-house path and feed the `/legal-hold` skill. That skill issues, refreshes and releases holds using your house template.